**Changing a payload that clients already use**

Yusuf's Model Context Protocol (MCP) server sends build notifications, and he wants to reshape their data. His plan is to bump a version number so that clients can request the old or new shape.

The MCP Events Extension (SEP-3415, created 2026-10-05, status Final) has no `schemaVersion` field on event types or occurrences, and no version negotiation at subscribe time. It relies on additive schema evolution, plus server-initiated termination when an event type is removed or changes in a breaking way. Yusuf should keep his changes additive where he can, and terminate the affected subscriptions if he makes a breaking change.

An in-band fingerprint for exact drift detection, such as a `payloadSchema` hash carried in `_meta` on the descriptor and echoed on each `EventOccurrence`, is only a possible follow-on. He cannot rely on it in this revision.